A developer who has run `ant auth login` with the Anthropic CLI already holds a profile that a Java program can authenticate with. Setting `ANTHROPIC_API_KEY` is another option, and so is setting `ANTHROPIC_AUTH_TOKEN`. None of the three involves writing a key into the code, which should be avoided. In the Anthropic Java SDK, including its use for Claude Managed Agents (beta), the call that resolves credentials from these places is the following:

```java
var client = AnthropicOkHttpClient.fromEnv();
```